To add redundancy, a recycling company's engineer copies the Helm settings from the first cluster to a second one, unchanged, so Claude can reach the route-planning tools from both. One value needs attention first.

A Claude Enterprise MCP tunnel should have three tunnel clients at most, counted over all installs. Each pod runs a tunnel client, and the chart's `gateway.replicaCount` defaults to 2. Two installs left at the default would make four clients, one too many.

The second install keeps the tunnel ID, domain, and routes of the first and sets its own count:

```yaml
tunnel:
  id: tnl_01...
  domain: abc123.tunnel.anthropic.com
  connectTokenSecret: tunnel-connect
gateway:
  replicaCount: 1
  config:
    routes:
      planner: http://planner-mcp.example.corp:8080
```

Two clients in the first cluster plus one here gives three. An Owner also creates a new connect token on the existing tunnel's page, named for this install.